**How do I stop the model from opening certain sites with the browser toolset in the Anthropic Python SDK?**

Pass a `url_policy` when you build your driver for `browser_toolset_20260801`. It is a function `url_policy(context, url)` that the SDK runs on the address of each `navigate` before the call reaches the driver. Return `None` to allow the address, and raise `ToolError` to refuse it.

```py
from anthropic.tools import ToolError
from anthropic.tools.browser import BetaURLContext

def policy(_context: BetaURLContext, url: str) -> None:
    if not is_allowed(url):  # your own check
        raise ToolError(f"blocked: {url} is not on an allowed host")

browser = MyBrowser(backend, url_policy=policy)  # MyBrowser is your driver class
```

The `back`, `forward` and `reload` actions are not put to the policy. It also never sees redirects, subresources or navigations that a page starts, so intercept requests in the driver too. With no policy set, `navigate` is not checked.